"Credential error," says the log of a Ruby app that drafts captions for a photography studio's galleries, minutes after its developer finished `ant auth login` on Linux. Her stopgap was to go back to an exported key.

The login from the `ant` CLI (the Claude API's command-line tool) succeeded, but the Ruby SDK is looking in another folder. With `XDG_CONFIG_HOME` set on Linux or macOS, `ant` uses `$XDG_CONFIG_HOME/anthropic`, while the Python, Java, Ruby and PHP SDKs read `~/.config/anthropic/`. The PHP SDK before 1.11.0 on Windows also differs from `ant`. The symptom is a 401 or a credential error.

The fix is to point the SDK at the folder `ant` uses:

```sh
ant auth status   # note the Config dir value
export ANTHROPIC_CONFIG_DIR="<Config dir value>"
```

She also unsets her stopgap `ANTHROPIC_API_KEY`, which would otherwise outrank the profile.